An in-house lawyer has installed a set of privacy workflows and wonders how they cope with laws that changed after the underlying model was trained. The privacy-legal plugin (Privacy Counsel Plugin) in Anthropic's claude-for-legal GitHub repository handles this with a reference file called the Privacy Currency Watch, at `references/currency-watch.md`.

The file lists the areas of privacy law most likely to have moved since model training: the COPPA rule, comprehensive US state privacy laws, cross-border transfers, FTC enforcement trends and response deadlines for data subject access requests. Its instruction is direct: "Before relying on an effective date, threshold, or obligation, verify it." The lawyer can read it as a map of where to check before trusting a draft. It was last verified on 2026-05-10 and describes itself as current as of May 2026.